Among the disciplines of eval hill-climbing (`/claude-api hillclimb`), the loop that edits a Claude-powered app and reruns a fixed eval, one concerns honesty about scores: do not tune on the same cases you score on. Doing so is a way of fooling yourself. The cases read while deciding on changes guide the work, while the final judgment rests on how the test-set score moved from the starting point.